The eval said the new Claude API setup for a banking app's help assistant was faster, the owner approved it, and it is now serving customers. The developer is about to close the ticket.

One step remains. A measured latency search compares many changes on an eval, re-runs the chosen setups in a fresh pass and reports seconds at a percentile picked for the workload. After cutover, the developer opens the production timing logs and checks them at that same chosen percentile. If the help assistant's search reported its wait at a particular percentile, a production average is a different number and is not the figure to check. The eval numbers describe the eval's tasks, and the logs show the wait on live traffic.